**Code review question: a teammate reads `$message->stopDetails->category` right after every Claude call, with no `if` around it. Fine?**

Ask for a guard. In the Anthropic PHP SDK, `stopDetails` is the object that describes a refusal, and it comes with responses whose `stopReason` is `'refusal'`. The pattern for inspecting it joins two tests: the stop reason must equal `'refusal'`, and `stopDetails` must not be null. Only inside that branch does the code touch `category` and `explanation`.

```php
if ($message->stopReason === 'refusal' && $message->stopDetails !== null) {
    echo $message->stopDetails->category;
    echo $message->stopDetails->explanation;
}
```

Keep both halves of the condition. Even after they pass, `category` itself may be null, so any code that stores or compares it should accept that case.